**Catching pushes that slip past an ask rule**

A command such as `git -C <dir> push` or `git -c <key>=<value> push` pushes code, yet it doesn't start with `git push`. In Claude Code's auto mode, that means it avoids the checkpoint from these `permissions.ask` rules, each of which matches on how a command begins (`git push` or `gh pr create`):

```json
{
  "permissions": {
    "ask": [
      "Bash(git push *)",
      "Bash(gh pr create *)"
    ]
  }
}
```

When your checkpoint has to examine the whole command text, add a PreToolUse hook.